**A teammate's design doc says "send the outcome as a late result." Late compared to what?**

Compared to the first result. In the vocabulary of async tools on the Claude Messages API, a call's first result is the one in the `user` message that comes immediately after the call. Any result for the same call that arrives after that one is a late result. The label describes timing only and implies no missed deadline.

Take a data export as an example. The first result says `status: "running"`. A progress update sent partway through, also with `status: "running"`, is a late result. The block that finally carries the exported data and ends the call is a late result too. Whether a result ends the call is a separate question, settled by its `status`.